**Q: Where can I get a list of the Compliance Access Keys that exist for our parent organization? I want to clean up old ones.**

Look at the `api_keys` array in the Compliance API's effective organization settings response (`GET /v1/compliance/organizations/{org_uuid}/settings`). It lists every Compliance Access Key configured for the parent organization, and you get the same list whichever linked organization you query. The exception is a key for one organization, which lists only that organization's keys.

Two kinds of old keys stay in the list on purpose. Deactivated keys appear with `is_active: false`, so you can review what previously had access. Keys holding only the retired `read:compliance_org_settings` scope also remain, for audit and cleanup, although that scope grants no access anymore.